`mcpdo` connections self-heal. When the transport to a Model Context Protocol (MCP) server drops, for example through an expired HTTP session or an exited stdio child, the experimental `mcpdo` client re-dials it transparently on next use with the stored credentials. There is one exception: an `auth_required` error means the user has to run `mcpdo connect` again.